Long family-history questions in a genealogy app sometimes come back unfinished. Claude uses web search, which runs on the server, and the app's Go loop treats the partial reply as the final answer.

The app should check `resp.StopReason`. In a manual tool-use loop with the Claude Go SDK, `anthropic.StopReasonPauseTurn` (`pause_turn`) means a server-side tool hit its iteration limit. To continue the turn, re-send the request with the paused assistant response already appended to the history. The loop below allows 5 consecutive resumes, fails after that, and resets its counter once a response is not paused.

```go
// pauses := 0 is declared before the for loop
messages = append(messages, resp.ToParam())

if resp.StopReason == anthropic.StopReasonPauseTurn {
    pauses++
    if pauses > 5 {
        log.Fatal("turn still paused after 5 resumes")
    }
    continue
}
pauses = 0
```

If a response has a container, send its ID on every later request as well.